Opening capture files one by one, the developer of a solar-panel sizing assistant on Claude Opus 5.5 is hand-counting how much reasoning his recordings contain before he pays to replay them.

The replay script for the Claude API's preserved-thinking check does that count. The check validates each replayed `thinking` block against the conversation that produced it, so a capture is useful only when its assistant turns hold such blocks. A dry run reports the number:

```text
python3 shared/preserved-thinking-migration/drop_block_probe.py captures/ --dry-run
```

With `--dry-run`, `drop_block_probe.py` validates the capture, prints the plan, including how many thinking blocks it will replay, and sends nothing. The count belongs before the replay: a capture that replays no thinking gives a perfect score that proves nothing, while every request in a `/v1/messages` replay is billed.